**Special cases posing as general ones: Patterns 23 and 40 in math-olympiad**

The math-olympiad plugin in the GitHub repository anthropics/claude-plugins-official is a competition math solver with adversarial verification. Its reference file verifier_patterns.md lists mental checks for a verifier that has no tools, only reasoning. Two of those checks deal with the distance between a special case and a general statement.

Pattern 23, "Formula's scope never stated", applies to any identity that a proof uses. The verifier asks whether the identity was proved for the general case, or for a special case that the author silently generalized. Running the check means tracing the identity back to the place where it was first introduced, noting the standing assumptions there, and confirming that those assumptions still hold at the point of use. The file's example is "κ₄ = 3d − 1", an identity derived for 2-piece Cantor sets. A proof that applies it to an m-piece set is in error, since the real formula for such a set involves additive energy and can differ by a constant factor.

Pattern 40, "One-line-proof-too-clean", approaches from the other side. Here the verifier does the generalizing on purpose: it extracts the proof's key step as a lemma in full generality, not specialized to the objects at hand, and tries a 2×2 counterexample against that lemma. The illustration is the claim "rank depends only on monomial support". The matrix [[1,1],[1,1]] has rank 1 and the matrix [[1,1],[1,−1]] has rank 2, although their support is the same, so the general lemma is false. In that example the specific case held because sgn(π) = f(S)·g(T) factors, and the file identifies this factorization as the real proof.